Each secret in the `oauth_exchange` flow of a self-hosted Claude Managed Agents server, which yields short-lived model gateway tokens, sits in a file that the configuration points to. An OAuth client secret sent with `client_secret_basic` or `client_secret_post` requires `inference.credentials.exchange.auth.secret_file`. A bearer token for the assertion callback (`bearer_file`) requires `token_file`, while a client certificate (`mtls`) requires both `cert_file` and `key_file`, all under `inference.credentials.assertion.auth`.

```yaml
inference:
  credentials:
    assertion:
      auth:
        type: mtls
        cert_file: /etc/cma/client.crt
        key_file: /etc/cma/client.key
```